While mapping which skills hand work to which, an engineering systems administrator looks for the numbered sequence that the design comparison belongs to and can't find one.

There is none. In Anthropic's Claude for Manufacturing plugin, the trade-study-report skill, which turns a filled-in matrix into a scored comparison and a decision memo, is not part of a named chain. It consumes directly from design-space-explore, reading the variant manifest that skill produces when one exists. The plugin describes this as the same producer-consumer relationship that breakdown-diagnosis has with daily-production-report in Chain 4. On the administrator's map, the right drawing is a single direct link from design-space-explore to trade-study-report, with no chain label attached to the pair.